**Q: Firefox is in the supported list for the Zoom Meeting SDK for Web, so Firefox on an Android phone is fine too, I assume?**

That assumption doesn't hold. Firefox on Android is not supported, because it uses the GeckoView engine. The browser support reference in the partner-built Zoom plugin for Claude flags this as an important exception.

Most Android browsers are Chromium-based, and on Android the SDK's features depend on two things: the Android OS version and the Chrome version. Android 10+ has full support. Chrome 112+ enables 720p in landscape mode.